Lucía built a cron script that uploads her data-cleaning agent's log files to cloud storage after each run. She would prefer that the conversation reach storage while the agent is still working.

A `SessionStore` in the Claude Agent SDK does this through its required `append` method. The SDK calls `append` while a query runs, passing a `SessionKey` that addresses the transcript and a batch of transcript entries. Each entry is a JSON-safe object and corresponds to one line in the local JSONL file that the SDK writes under `~/.claude/projects/` by default. In Python, which Lucía uses, the method is:

```python
async def append(
    self, key: SessionKey, entries: list[SessionStoreEntry]
) -> None: ...
```

Her implementation writes each batch to her backend under that key. She must also implement `load`, the other required method, and attach the adapter with `ClaudeAgentOptions(session_store=store)`.